The reconciliation skill in the finance plugin of Anthropic's knowledge-work-plugins GitHub repository sorts reconciling items by age. A reconciling item is a difference found when a general ledger balance is compared with a subledger, bank statement or third-party balance. The skill uses four age buckets, each with a status label: 0-30 days is "Current", 31-60 days is "Aging", 61-90 days is "Overdue", and 90+ days is "Stale". Tracking age this way is meant to identify the stale items that need escalation.